An analyst at a drug discovery company opens her results table expecting the share of each cell type per tissue spot and finds entries that are not numbers at all. She ran DestVI, the scvi-tools method that estimates cell type proportions at each spot using a single-cell reference, and retrieved the output this way:

```python
proportions = spatial_model.get_proportions()
```

NaN proportions have their own entry in the troubleshooting table of the spatial deconvolution guide, which belongs to the scvi-tools skill in Anthropic's bio-research plugin. The stated cause is missing cell types, and the fix is to ensure that all expected types are present in the single-cell reference. She can list what the reference contains and compare it with the types she expects in her tissue:

```python
cell_types = adata_sc.obs['cell_type'].unique()
```

If an expected type is absent from that list, she needs a reference that includes it.